Access control and data exposure in the Model Context Protocol (MCP) were untouched when the error code for a missing resource moved from `-32002` to `-32602` (Invalid Params). Error code values were the only thing that changed. For that reason, SEP-2164, "Standardize Resource Not Found Error Code", created on 2026-01-28 and now at Final status, recorded no security implications for the change.